A tenant was hurt on a stairway that broke a city safety ordinance, and her lawyer asks whether the violation itself can anchor the claim. The relevant template in the claim-chart skill, part of the Litigation Counsel plugin in Anthropic's claude-for-legal repository, is negligence per se. Its baseline has four elements. The defendant violated a statute, ordinance, or regulation. The violation proximately caused the plaintiff's injury. The plaintiff is in the class of persons the statute was designed to protect. The harm is of the type the statute was designed to prevent. A violation alone therefore satisfies only the first element, and the lawyer still has to address the other three. The list is a baseline to be confirmed against the jurisdiction's pattern instruction or governing statute.